Monthly invoicing, available to Claude Console organizations with an invoicing arrangement set up through Anthropic's Sales team, produces a bill after usage. Anthropic aggregates usage across API calls, Console usage and any other services associated with the account, and bills it at standard pay-as-you-go pricing. At the end of each calendar month the organization receives an invoice from Stripe and pays it by entering payment details in Stripe.